Two weeks into an internship, Tomás keeps hitting blocks of Swift that he can't follow, and his mentor has also asked him to document a networking class that nobody ever described. He has been interrupting senior engineers for the first problem and postponing the second.

Claude in Xcode includes coding tools for both. In Xcode 26, where Claude Sonnet 4 powers these tools, Tomás can highlight a confusing section of code and get an explanation of it. For the networking class, he can have Claude generate documentation for the code. Access depends on his account: if his company is on a Team or Enterprise plan, he needs a premium seat, while individuals can use a Pro or Max plan.